# Reference card: where Claude Desktop configuration keys can come from

Third-party (3P) deployments of Claude Desktop can receive settings from MDM (device management), from a local configuration file, or from a bootstrap server. Version 1.25927.0 (2026-08-04) widened the delivery options for two groups of keys.

**Keys that gained MDM and local-file delivery.** These three also remained deliverable by a bootstrap server:

- `claudeAiImport`
- `deploymentDisplayName`
- `deploymentDisplaySubtitle`

**Keys that gained bootstrap-server delivery:**

| Area | Keys |
|---|---|
| Foundry | `inferenceFoundryTenantId`, `inferenceFoundryClientId` |
| Bedrock | `inferenceBedrockProfile`, `inferenceBedrockAwsDir`, `inferenceBedrockAwsCliPath` |
| Vertex | `inferenceVertexCredentialsFile` |
| Credential helper | `inferenceCredentialHelper`, with its TTL, timeout, and silent-refresh keys |
| Other | `disableDeepLinkRegistration`, `microsoftAuthBroker`, `userContentRendererUrl` |

Among these, the keys that name a local executable go through a user consent prompt. The prompt asks each user once when the bootstrap configuration includes settings that run local commands. `trustBootstrapLocalExec` set to `true` accepts them in advance. That key defaults to `false`, is accepted only from MDM or a local configuration file, and was renamed `trustBootstrapDelivery` in v1.26832.0 with the old name still working.

**Related credential keys from the same release.** An administrator reviewing inference credentials should also know two sign-in keys added for 3P deployments. `inferenceGatewayOidcAuthFlow` covers gateway credentials, and `inferenceVertexWorkforceAuthFlow` covers Vertex workforce-identity credentials. Each selects where identity-provider sign-in runs. The default is the system browser, and the alternative is the operating system's Microsoft account broker on Windows and macOS. The broker lets sign-in satisfy Conditional Access policies that require a managed device.